**The entity-compliance skill and cached filing schedules**

The entity-compliance skill, part of Anthropic's claude-for-legal corporate-legal plugin, instructs Claude: "Do not rely on a cached schedule." For every entity, the current filing schedule is to be confirmed with the registered agent or the relevant Secretary of State. The skill's stated reason is that state schedules change: some states move from fixed dates to anniversary-based schedules and back, fee structures are revised, and filing categories are reclassified. The tracker records the dates the user confirms.